A graduate student named Ilse is building a small interactive viewer for her lab's experiment results. Her supervisor told her to use the software development kit (SDK) made for this type of app, and she wonders whether an add-on exists that gives her coding assistant skills aimed at that exact kit.

The MCP Apps plugin on the Claude marketplace is the one to look at. According to its listing, it provides "Skills for creating MCP Apps with the MCP Apps SDK." The kit her supervisor meant is the MCP Apps SDK, so the plugin's skills target the same toolkit she was asked to use. The listing presents the plugin as a Claude Code skill for building MCP Apps with interactive UIs, which means Claude Code is where Ilse would use it. Its page is at claude.com/marketplace/plugins/mcp-apps.